A DevOps contractor wants the company's start-up script to tidy the command it receives: sort the flags, append one of her own, and pick out a value by looking at the argument after a flag name.

All three ideas conflict with Claude Code's launcher contract for `CLAUDE_CODE_PROCESS_WRAPPER` (v2.1.208 or later, ignored on Windows). A launcher may not reorder, absorb, or add to Claude Code's arguments. It strips only its own arguments, which arrive first, and hands the remainder to `exec` untouched. For the value `/opt/corp/launcher --profile cc`:

```bash
#!/bin/sh
if [ "$1" = "--profile" ]; then
  profile="$2"
  shift 2
fi
exec "$@"
```

Relying on how Claude Code spells its flags is fragile as well. A value can come as `--flag value` or as `--flag=value`, and a given flag may switch form between versions.